**Using a Git host's ZIP download for validation**

A ZIP downloaded from a Git host wraps everything in one folder, and the Claude Enterprise Plugins API accepts that layout as well as contents placed at the root. The file must stay within 32 MB and use only DEFLATE or STORE compression. Send it as `multipart/form-data` containing a single named file part and no extra form fields. That part is called `archive`, and the endpoint is `validate_archive`, called like this from Python:

```python
client = anthropic.Anthropic()

with open("claude-plugins.zip", "rb") as archive:
    report = client.organization.plugin_marketplaces.validate_archive(archive=archive)

print(f"total_plugin_count: {report.total_plugin_count}")
```